**Q: Is the "Custom" role in Claude Enterprise basically the User role with extras added on top?**

No, it starts from nothing. A member whose role is Custom has no default capabilities or permissions. Everything they can do comes from the custom roles assigned to the groups they belong to. The User, Admin, and Owner roles work differently because each includes built-in permissions. This has a practical consequence: a Custom member who is in no groups, or whose groups have no custom roles assigned, has no permissions, can't access any products, and lands on their settings page at sign-in. Set up the groups and custom roles before switching someone to Custom.